Mireille, a freelance developer, keeps pasting design advice into every user message when she asks Claude for landing pages. The Claude Cookbook guide "Prompting for frontend aesthetics" (October 21, 2025) places that advice in the system prompt. Its Python SDK notebook joins `BASE_SYSTEM_PROMPT` (role, tech stack, HTML output format) and `DISTILLED_AESTHETICS_PROMPT` (guidance on typography, color, motion and backgrounds) with a blank line, then passes both to a helper that streams from `claude-sonnet-5-5`. A shortened version:

```python
import os
from anthropic import Anthropic

client = Anthropic(api_key=os.environ.get("ANTHROPIC_API_KEY"))

def generate_html_with_claude(system_prompt, user_prompt):
    full_response = ""
    with client.messages.stream(
        model="claude-sonnet-5-5",
        max_tokens=64000,
        system=system_prompt,
        messages=[{"role": "user", "content": user_prompt}],
    ) as stream:
        for text in stream.text_stream:
            full_response += text
    # the full helper then extracts the HTML, saves it and opens it

BASE_SYSTEM_PROMPT = """
You are an expert frontend engineer skilled at crafting beautiful, performant frontend applications.
"""  # opening line only

DISTILLED_AESTHETICS_PROMPT = """
<frontend_aesthetics>
You tend to converge toward generic, "on distribution" outputs. In frontend design, this creates what users call the "AI slop" aesthetic. Avoid this: make creative, distinctive frontends that surprise and delight.
</frontend_aesthetics>
"""  # opening lines only

USER_PROMPT = "Create a SaaS landing page for a project management tool"

generate_html_with_claude(BASE_SYSTEM_PROMPT + "\n\n" + DISTILLED_AESTHETICS_PROMPT, USER_PROMPT)
```

In the guide's example run, the page took 98.2 seconds, was saved as `html_outputs/20251021_101010.html` and opened in the browser.